**The `"format"` field in a Bedrock `"document"` object**

`"format"` is a required field of the `"document"` object, the content item used to send a PDF to Claude on Amazon Bedrock. For a PDF file its value is the string `"pdf"`. It sits beside the `"name"` and `"source"` fields, as in this Python dictionary, where `file_bytes` holds the PDF read as binary data:

```python
{"document": {"format": "pdf", "name": "earth", "source": {"bytes": file_bytes}}}
```